A deployment assistant asks permission before releasing a build, and the team can answer from a web dashboard or a terminal client. Two engineers reply moments apart with opposite answers, and the developer's code keeps whichever came last. The Claude Managed Agents Python reference tool loop (`anthropic` 2.19.0+, Python 3.11+) keeps the first processed `user.tool_confirmation`, the event that allows or denies a call:

```python
if event.type == "user.tool_confirmation" and event.processed_at:
    states.setdefault(event.tool_use_id, event.result)
```

`states` maps call IDs to their state, and `setdefault` writes only when no entry exists, so later confirmations leave the decision unchanged. The sender doesn't matter: another client or an earlier run of the process can approve. A script able to use an API key, a Claude API access token or a self-hosted worker's cloud credentials could approve its own call, so keep those out of its reach.